# Glossary: terms behind Claude's beta computer use versions

**Computer use tool.** A client-side tool in the Claude API that lets Claude take screenshots and drive a mouse and keyboard in a desktop your application controls. Its newest form is the `computer_toolset_20260801` toolset.

**Earlier tool version.** One of two older forms that remain available in beta, named `computer_20251124` and `computer_20250124`. Their parameters are described in the beta Messages API reference.

**Beta header.** The `anthropic-beta` value that an earlier version requires on every request. The dates match: `computer-use-2025-11-24` goes with `computer_20251124`, and `computer-use-2025-01-24` goes with `computer_20250124`. A bash or text editor tool in the same request needs no such header.

**`betas`.** The SDK option that carries the header value. C# and Go spell it `Betas`, Java uses `.addBeta()`, and Rust uses `.add_beta()`.

**Beta namespace.** The part of an SDK client through which calls to either earlier version are made, as opposed to the standard client.

**Model list for `computer_20251124`.** Claude Opus 5, 4.8, 4.7, 4.6 and 4.5; Claude Sonnet 5 and 4.6; Claude Fable 5.1 and 5; Claude Mythos 5.1 and 5. Amazon Bedrock adds five more, given the `computer-use-2025-11-24` beta header: Claude Fable 5.2, Claude Mythos 5.2, Claude Opus 5.5, Claude Sonnet 5.5 and Claude Haiku 5.5.

**Deprecated and retired.** Two lifecycle states that affect these versions. On Anthropic-operated platforms, Claude Opus 4.5 is deprecated, while Claude Opus 4.1, Claude Opus 4, Claude Sonnet 4.5 and Claude Sonnet 4 are retired. The Model deprecations page lists the dates and recommended replacements.

**Partner-operated platform.** A platform that decides its own retirement schedule, so a model's status there can differ from its status on Anthropic-operated platforms.